Marcus connected his newsroom's own search server to Claude Desktop on third-party (3P), yet reporters' web lookups still go through the inference provider. He has been telling people to name the newsroom tool in every prompt.

In Claude Desktop 20.24353.0 or later, Web Search can use a remote MCP server's search tool in place of the provider's search. Marcus adds this to the server's entry in `managedMcpServers`, replacing `search_web` with his tool's own name:

```json
"replacesBuiltinTools": { "WebSearch": "search_web" }
```

His tool receives the search terms in an argument named `query`, so it has to accept that name.

With this setup, two conditions turn Web Search off: `disabledBuiltinTools` listing `"WebSearch"`, or the built-in web search (the bundled `websearch` server) also being configured. Marcus checks for both. Laptops on earlier versions still search through the provider until they're updated.